**Export and import between computers**

**Export and import between computers** is an administrator setting in Claude for Government that lets users take their Claude Desktop data to another device. It is off by default. With it on, a user saves a zip file of their computer account's Claude Desktop data. The file is unencrypted, and any user in the same tenant who has the setting on can import it. The zip file doesn't pass through the Claude for Government service, and the service keeps no record of exports or imports.